The blog post "best practices for prompt engineering," published at https://claude.com/blog/best-practices-for-prompt-engineering, is Anthropic's recommended reading on prompt engineering as a general craft. Its scope extends beyond Claude-specific techniques. Despite the similar name, it is separate from "Prompting best practices," the documentation page that serves as the living reference for prompting Claude and tuning prompts for the latest models.